# Migration checklist: global to regional Claude endpoints on Amazon Bedrock in TypeScript, Ruby and PHP

Use this list when an application on Bedrock's `bedrock-runtime` endpoint moves Claude Opus 4.6 from the global endpoint, which routes dynamically, to a regional (CRIS) endpoint tied to a geography.

- [ ] **Confirm the prefix.** Choose a regional prefix accepted by your model, for example `us.`, and put it where `global.` was.
- [ ] **Match the region.** Requests under `us.` go to a covered AWS region like `us-west-2`. Requests under `au.` go to one like `ap-southeast-2`.
- [ ] **Account for price.** Regional endpoints cost 10 percent more than global ones on Claude 4.5 and later models outside AWS GovCloud.
- [ ] **Keep the SDK pinned.** Models numbered 4.6 or lower need a release from before the `2026-10-21` default API version.
- [ ] **Update TypeScript.** The constructor accepts `awsRegion`:

```typescript
import AnthropicBedrock from "@anthropic-ai/bedrock-sdk";

const client = new AnthropicBedrock({ awsRegion: "us-west-2" });
const message = await client.messages.create({
  model: "us.anthropic.claude-opus-4-6-v1",
  max_tokens: 256,
  messages: [{ role: "user", content: "Hello, world" }]
});
```

- [ ] **Update Ruby.** Either leave `Anthropic::BedrockClient.new` bare and let `AWS_REGION` decide, or write `Anthropic::BedrockClient.new(aws_region: "us-west-2")`. Pass `model: "us.anthropic.claude-opus-4-6-v1"` to `client.messages.create`.
- [ ] **Update PHP.** The client still comes from `Bedrock\Client::fromEnvironment()`. The `model` argument changes from `'global.anthropic.claude-opus-4-6-v1'` to the `us.` form:

```php
<?php

use Anthropic\Bedrock;

$client = Bedrock\Client::fromEnvironment();
$message = $client->messages->create(
    maxTokens: 256,
    messages: [['role' => 'user', 'content' => 'Hello, world']],
    model: 'us.anthropic.claude-opus-4-6-v1',
);
```